The Firebase plugin for Claude Code goes beyond operations on data, users and messages. It also provides security rules validation and project configuration tools for Firebase projects. A developer using the plugin can therefore have security rules validated and work on the configuration of a Firebase project from within Claude Code.